# Design note: where organization settings outrank user choices in Claude Desktop

Four Claude Desktop changes from September 2026 limited what an individual user could override. Three applied to third-party (3P) deployments, and one was a general Cowork change.

**Inference provider (3P).** From v2.9939.2 (2026-09-24), the managed configuration alone selected the provider for Code tab sessions. Any Claude Code provider-selection environment variable, whether in the user's environment or in the app's Settings, was ignored. Most of them had been ignored before that release.

**Fast mode (3P).** The same release started Claude Code with fast mode turned off in Code and Cowork sessions. A user who typed `/fast` was told that fast mode is not available.

**Plugin marketplaces (3P).** Setting `userPluginMarketplacesEnabled` to `false` once blocked only the adding of marketplaces. Version 2.16120.0 (2026-09-29) extended it to every marketplace that the organization did not provision: the app hid them, refused installs and updates from them, and told Code and Cowork sessions not to load their plugins.

**Tool approvals (Cowork tasks on the user's computer).** Version 2.16120.0 made an organization's "Restrict to Ask" policy on a connector tool take precedence over the user's "Skip all approvals" mode, so the tool asked for approval anyway. This held for newly started tasks only, which means that a test of the policy needs a fresh task. The release also changed file tools: an ask policy on one produced an approval prompt, where it had previously refused the call.